After creating an identity rule for his cluster, a developer building a library-loans chatbot opens the chart's configuration file. He can't tell how the install learns which rule and which organization to use.

For programmatic access, the Helm chart for MCP tunnels on Claude Platform (research preview) reads both from `values.yaml`. The key `api.wif.federationRuleId` takes the ID of the Workload Identity Federation rule, in the form `fdrl_...`. The key `api.wif.organizationId` takes the organization ID, a UUID.

```yaml
api:
  wif:
    federationRuleId: "fdrl_..."
    organizationId: "00000000-0000-0000-0000-000000000000"
```

He replaces both placeholders with his own values. The chart's setup component exchanges the cluster's projected ServiceAccount token through that rule. The `api.wif.*` values are identifiers, not secrets.